# Briefing: Safeguards and Limits of the SuperBooks Connector

**Subject.** The SuperBooks connector gives Claude access to a user's account in SuperBooks, a bookkeeping product for freelancers and small teams. The controls below are the ones that the SuperBooks listing in the Claude marketplace describes.

**Authorisation.** According to the listing, every connection goes through OAuth with per-scope consent, meaning that the user agrees to each area of permission, or scope. When a scope has not been granted, a tool that depends on it is never offered.

**Destructive operations.** Deleting records and voiding invoices are classed as destructive. They sit behind a switch named "Destructive AI tools," which is set at team level and is OFF by default. The switch is an addition to the credential's scope and does not replace it, so a delete or a void needs both the switch turned on and a credential that holds the scope.

**Credential limits.** A credential is rate-limited to 120 calls a minute. It can be revoked instantly from Settings > Developer.

**Stated exclusions.** The listing also names things that do not happen with the connector. No purchases are made in-chat. No images, video or audio are generated. No ads are served.

**Availability.** The listing says that the connector works on every SuperBooks plan.